The retry-on-truncation pattern that works in the Java and PHP tool runners does not carry over to C#. In the Claude API's C# SDK, the beta tool runner exits after a response that stops with `max_tokens`, even when the loop body has just changed the parameters. That follows from a general rule: only three stop reasons let the C# loop go on, namely `compaction`, `pause_turn` and `tool_use`. The safe place to call `SetParams()` or `PushMessages()` is a turn that stopped with `tool_use`.